The owner of a contract machining firm likes the idea of fast customer notices, but he worries that an AI tool might tell his largest customer about defective parts before anyone on his staff has read the message.

In Anthropic's Claude for Manufacturing plugin, the `ncr-writeup` skill rules that out. When a nonconforming part reaches a customer, which the skill calls an escape, Claude is told to produce the notification automatically, but only as a draft. Nothing customer-facing is to leave without a quality owner approving it. This is the plugin's Chain 2 and Chain 5 approval gate. The skill describes an escape notification as the most consequential thing the plugin will ever put in front of a person, and it states its aim in one line: "Speed is the point; unattended sending is not."